**I saw `~~project tracker` in a Cowork plugin file. Typo?**

It is deliberate. A Claude Cowork plugin meant for sharing outside the company that wrote it may have parts that each user must adapt. Such a plugin can refer to external tools by category rather than by specific product, for example "project tracker" instead of "Jira". Anthropic's create-cowork-plugin skill has these spots marked with two tilde characters to show that they require customization, as in this line:

```
create an issue in ~~project tracker
```

The double tilde flags `project tracker` as a generic category to be adapted to the tool an individual user has.